**We lock down networking with a `limited` environment in Claude Managed Agents. What should I set up beforehand so an agent using the GitHub MCP server can start sessions?**

In a `limited` environment, session creation checks each MCP server the agent declares. If a server's host is missing from `allowed_hosts`, the request fails with a 400 error. The GitHub MCP server lives at `https://api.githubcopilot.com/mcp/`, so its host needs to be on that list.

The other route is setting `allow_mcp_servers` to `true` in the environment's networking, which turns the check off.

SDK spellings differ. `allowed_hosts` is `allowedHosts` in Java and PHP, and `AllowedHosts` in C# and Go. `allow_mcp_servers` is `allowMcpServers` in Java, `allowMCPServers` in PHP, `AllowMcpServers` in C#, and `AllowMCPServers` in Go. Managed Agents is in beta.